`WorkspaceMember` is the object that the Claude API's Get Workspace Member endpoint returns. It represents one user's membership in one Workspace. The example 200 response shows four fields, which are `type`, `user_id`, `workspace_id` and `workspace_role`:

```json
{
  "type": "workspace_member",
  "user_id": "user_01WxYzAbCdEfGhJkMnPqRsTu",
  "workspace_id": "wrkspc_01AbCdEfGhJkLmNpQrStUvWx",
  "workspace_role": "workspace_admin"
}
```